**New to evals here. My random sample of historical tickets is nearly all easy stuff. Does that tell me how Claude routes the tangled ones?**

Unusual or complex tickets have a criterion of their own in Claude-based ticket routing, called edge case handling, and it calls for a dedicated test set. Collect challenging tickets into that set, for instance a message that mixes a billing dispute with a software bug, and measure routing accuracy on the set.

The target is at least 80 percent accuracy on these inputs. That bar sits below the 90–95 percent that industry benchmarks often set for overall routing accuracy, which is the share of all tickets sent to the right team or person on the first try.